Turning on an organization's Compliance API takes a three-line block of configuration in the Anthropic Terraform provider:

```terraform
resource "anthropic_compliance_settings" "example_compliance_settings" {
  state = { enabled = {} }
}
```

The middle line does the work, selecting `enabled` with an empty object inside `state`. This block is the example that the provider's documentation gives for the resource type `anthropic_compliance_settings`, under the name `example_compliance_settings`.